**Q: For the Deal Desk chat panel, I figured I'd load the event history first and then open the live stream. Is that the right order?**

The workshop does it the other way round. In TODO 5 of Deal Desk (`app/api/stream/[id]/route.ts`), the browser's chat panel opens an `EventSource`, and your handler bridges the Claude Managed Agents events to it using `client.beta.sessions.events.list()` together with `.stream()`. The order is: open the live tail first, backfill from history, write `READY`, and then tail. `lib/sse.ts` takes care of the SSE protocol and removes duplicate events, so you write only the loop. Once it works, the sub-agent thread tabs and their per-thread streams appear too; they follow the same shape in `stream/[id]/thread/[threadId]`.